Attio's integration for Claude handles the record-keeping that follows a conversation with a contact. According to the Attio listing in the Claude marketplace, users working in Claude can log notes from calls and meetings, track engagement history, and create follow-up tasks with deadlines. Attio is a CRM, or customer relationship management system, and the integration lets people update it from Claude.